Consider a support agent on Claude Managed Agents (beta) that reads a ticket, looks up the order, consults a help center, and drafts a reply. Only the help center, fetched through `web_fetch`, needs network access from the environment; order lookups happen in your own application and add nothing to the host list. A one-entry `allowed_hosts` list under `limited` networking is enough, passed in Python to `client.beta.environments.create`:

```python
environment = client.beta.environments.create(
    name="support-agent",
    config={"type": "cloud", "networking": {"type": "limited", "allowed_hosts": ["help.example.com"]}},
)
```